The order of precedence for Claude Tag domain entries has Agent Proxy, in Anthropic-hosted environments, stop at the first Bundle level with a match, starting from the Slack channel. Three exceptions apply:

- A request that an allow entry lets through usually still gets a matching credential from a wider level.
- Read-only entries, which the API can read but not change, can have a priority that the API doesn't show.
- A channel with channel-only access can't use credentials from its workspace or a wider level.

Domain entries are allow and block rules in the Claude Tag API, a beta available only to Claude Enterprise organizations.